Stuck at a hotel on a borrowed computer, a media buyer named Priya types to her assistant, "I'm in the browser and I can't install anything here. Can I still research a competitor's brand?"

The quickdesign skill, in the anthropics/claude-plugins-community repository, tells Claude to treat a message like this as a cue for QuickDesign's MCP path, the remote server at `https://app.quickdesign.io/api/mcp` that needs no local binary. The skill lists the signals: the user is on claude.ai, on the web or in a browser; doesn't want to install anything or isn't on their dev machine; is in Claude Desktop and wants to avoid config files, since Desktop's GUI connector works with the same OAuth flow; or asks about brand research, cost lookup or generation while not running a terminal. Priya's message matches several, so the skill directs Claude to point her at MCP.